Planning Opportunities is the fifth numbered part of the sample `/pre-meeting` document in Anthropic's Claude for Financial Advisors plugin. It lists topics to discuss, model or flag. For the fictional Miller household those are rebalancing, a partial Roth conversion, 529 funding and an age-59½ milestone. A plan snapshot from the planning platform closes it, giving the date the plan was last updated, net worth, probability of success and goals.